**I inherited code that sends a `max-tokens-3-5-sonnet-2024-07-15` header. What was it for, and was it still required later on?**

That header unlocked longer responses from Claude Sonnet 3.5 on the Claude API. On July 15, 2024, Anthropic launched outputs of up to 8,192 tokens for that model as a beta, which you turned on by sending:

```
anthropic-beta: max-tokens-3-5-sonnet-2024-07-15
```

The requirement lasted about five weeks. On August 19, 2024, 8,192-token outputs on Claude Sonnet 3.5 left beta, and from then on the header was no longer needed. Your code was probably written during that beta period, and you can remove the header value.